Gloria, an electrician who runs her own crew, tried asking an AI assistant about marketing and could not tell whether the answers were good, because she knows little about marketing. She wants a dependable way to judge what she can trust it with.

The fix is to test Claude, or any AI assistant, on a domain she knows well enough to spot an error immediately. Profit margin calculations, local zoning rules, and industry licensing requirements are typical choices, and licensing suits Gloria. Before opening a conversation, she writes down the topic, two or three facts any decent source should get right, one common misconception people have about it, and one thing that is genuinely tricky to explain well. Those notes become her testing ground, so she can compare the assistant's output against material she is able to verify herself.